Nadia, a data scientist, has finished a notebook that turns questions into SQL queries and wants to submit it to the Claude Cookbooks, the anthropics/claude-cookbooks repository on GitHub. She is staring at the empty title box and is about to type "My new notebook".

The repository's contributing guide, CONTRIBUTING.md, asks that pull request titles use conventional commit format. It is the same pattern the guide prescribes for commit messages:

```
<type>(<scope>): <subject>
```

The listed types are `feat`, `fix`, `docs`, `style`, `refactor`, `test`, `chore` and `ci`. The type `feat` marks a new feature, and one of the guide's example commit messages fits her case:

```
feat(skills): add text-to-sql notebook
```

Nadia can use that line as her pull request title. Had she only updated the installation steps, the guide's example `docs(readme): update installation instructions` would show the shape to follow.